An engineer building a log viewer for his company's Claude Platform activity notices an Access Transparency event of the type `cmek_preserve`. His display template prints "initiated by a staff reviewer" for it, and he has no labels ready for the reason attached to the event.

These events record CMEK content preservation, and the template's assumption is wrong. A preservation event gets written in both possible cases: when a human reviewer initiated the preservation, and when an automated safety pipeline did. The existence of the event alone doesn't show that a person started it, so that wording should go. For labels, two preservation reason codes were documented on July 10, 2026: `policy_violation_investigation` and `csae_report`. The viewer should recognize both strings exactly as written.